For a drone-inspection reporting service, an engineer is writing a function that takes a request Claude declined and rebuilds it for a second model, called the fallback model. She wants a checklist of what the function must rewrite, since the Claude API validates the retry like any other request.

Four of the settings to check are these:

- `model` becomes the fallback model's ID as it is named on the platform in use.
- `output_config.effort` must hold an effort level that the fallback model offers.
- `speed: "fast"` is deleted, unless she has fast mode on the fallback model.
- Async tools work only when the fallback model supports them.

If the retry also sends a credit token to redeem fallback credit, a further limit applies: she may change only what the credit's fields-that-must-match rules allow.